**Turning nested test output into a table**

Ingrid, a data scientist at a publisher, scrolls through a deeply nested results file from Promptfoo, an open source LLM evaluation toolkit, and copies scores by hand. The Claude Cookbook guide "Retrieval augmented generation" (July 2, 2024) shows Python that flattens it into a pandas DataFrame:

```python
import json
import numpy as np
import pandas as pd

with open("data/end_to_end_results.json") as f:
    data = json.load(f)

df = pd.DataFrame(data["results"]["results"])
df["provider"] = df["provider"].apply(lambda x: x["label"] if isinstance(x, dict) else x)
df["prompt"] = df["prompt"].apply(lambda x: x["label"] if isinstance(x, dict) else x)

def extract_score(x):
    if isinstance(x, dict) and "score" in x:
        return x["score"] * 100
    return np.nan

df["score"] = df["gradingResult"].apply(extract_score)
```

Per-test rows sit two levels down, at `data["results"]["results"]`. The `provider` (the model setup being tested) and `prompt` fields give up their `label` when they are dicts. Each `gradingResult` score is multiplied by 100 to make a percentage, and a row without a score gets `np.nan`.